An esports league removed its Claude connection from a cluster managed by Argo CD. The final check still lists a few pods, and one object refuses to disappear however often the engineer deletes it.

After removing a Claude Enterprise MCP tunnel install from Kubernetes and deleting its Secrets, confirm the result with the install's own cluster context and name:

```bash
kubectl -n mcp-tunnel get pods,secrets
```

The list should show nothing from this install, with one allowance: any renewal pods that stay on Argo CD are expected. If the league's leftover pods are renewal pods, the check passes for them.

The stubborn object needs a manual fix. With Argo CD, when an object stays, remove its `argocd.argoproj.io/hook-finalizer` finalizer, for example with `kubectl edit`.